An IT administrator at an engineering consultancy scripted a headless browser to click through the Claude Console settings whenever a client project starts or ends. The script breaks each time a button moves.

The Admin API is the supported alternative. Anthropic released it on November 21, 2024, so that users could manage their organization's resources programmatically. The administrator can replace the simulated clicks with Admin API calls and run them from the same project-setup job.

One later change affects how such a script authenticates. As of January 7, 2027, API keys by default could no longer perform sensitive actions, such as inviting members, in a Claude Console organization, and an access token was to be used instead. A setup job that invites people should account for that default.